On long jobs, a wedding-seating planner's agent asks for the guest list of table nine and never gets it. The logs show the connection dropping shortly before, and the Python process exiting cleanly.

The app runs the Claude Managed Agents session tool runner, which executes allowed custom tool calls, as a task beside its own event loop:

```python
runner = client.beta.sessions.events.tool_runner(session.id, tools=[get_guests], max_idle=None)
async with asyncio.TaskGroup() as group:
    running = group.create_task(runner.until_done())
    await follow_session(client)
    running.cancel()
```

The runner does reconnect by itself, but it is cancelled the moment `follow_session` returns. If that developer-written loop returns because its stream failed or closed early, nothing is left to execute the agent's later tool calls.

The fix belongs in `follow_session`: it keeps reconnecting until the turn is over, meaning that it has read `session.status_terminated`, or `session.status_idle` with a `stop_reason.type` other than `requires_action`.